After a week of speed tweaks, a logistics developer's dispatch agent on the Claude API feels quicker, but dispatchers report more wrong routings. He has no baseline and cannot tell which change caused them.

What he lacks is an eval: a fixed set of tasks with known right answers, scored the same way under each configuration. The Claude Cookbook on latency optimization advises building a robust one before applying any latency optimization, because several levers trade capability or cost for speed and the eval shows how each one changes overall performance. The cookbook's eval scores its 154 tasks on four measures: accuracy, time to first token (TTFT, the wait for any response), time to last token (TTLT, the wait for the entire final response) and cost per task. A task counts as correct there when every field the agent records matches the answer key.